# Runbook: preparing Claude Enterprise users to import their history

**Scope:** the third phase of a move to Claude Desktop on 3P, the desktop app deployed on a third-party inference provider. **People:** an Owner, the Primary Owner, and the communications lead.

Each user copies their own claude.ai history into the new deployment, so the import must be ready before any wave moves.

**1. Enable import.** Turn on member data export and the import wizard.

**2. Pick optional settings.** These include the import prompt, the organization allowlist, and rollout by group. The alternative to open import is `allowedOrganizationUuids` set to your organization's ID. Once the list is set:

- Users import by signing in, and only from organizations on the list.
- Personal accounts are refused.
- Importing from a file, or from earlier sessions on the computer, is switched off.

The list takes effect on Claude Desktop 2.26454.0 and later. Older releases ignore it.

**3. Test the network.** Confirm that devices can reach the hosts that sign-in import needs.

**4. Keep a record.** The Primary Owner runs an organization export and downloads the file immediately. The link is valid for 24 hours and may work only once.

**5. Notify users.** Send each wave the Checklist for users together with the cutoff date for claude.ai.

**6. Notify developers.** Send Claude Code CLI users the Checklist for developers so they pull down cloud sessions before the cutoff date. Their Claude Code managed settings, deployed in the previous phase, carry the provider variables, pinned models, model limits, and `allowedProviders`.

**7. Freeze identity changes.** Hold any change to the claude.ai SSO connection or SCIM directory until the last import, or place the switch between waves.